One trade-in negotiation at a car dealership never settles into small requests. The C# assistant on `claude-opus-4-7` re-uploads the chat after the server loses it, yet the very next turn finds it missing again.

The assistant uses the SDK thread helper for message threads (beta, header `message-threads-2026-08-12`). When a continue request, which carries only new messages, returns `thread_not_found`, the helper replays the full conversation in a new create request. If the first continue request after that replay returns `thread_not_found` again, the API might be unable to store this conversation.

What follows depends on how the helper was created. With `UnsupportedRequestBehavior` set to `ContinueUnthreaded` (Python: `unsupported_request_behavior` set to `continue_unthreaded`), the helper stops using `thread`. Without that setting, it replays the whole conversation on every turn, which matches the dealership's logs. Setting the option at creation ends the cycle.